**We use code execution heavily. Could that distort the "no user profile" figure in our Claude usage report?**

Yes. When you call the usage endpoint with `group_by[]=user_profile_id`, the row whose `user_profile_id` is `null` covers usage that named no user profile. It also counts usage that isn't a request, such as code execution container time. To separate that out, also group by `product` and ignore the rows whose `product` is `null`.

This report measures what Anthropic received on the Claude API and on Claude Models on Google Cloud (Anthropic managed). It belongs to the Usage and Cost Analytics API, which is in beta, so check that API's page for the beta header and credentials.